Getting a file ID for a local PDF is the first step before Claude can read it by reference. In TypeScript, open the PDF as a stream, convert it with the awaited `toFile` helper while declaring its type, and hand the result to the Files API. The ID comes back in `id` and the byte count in `size_bytes`. The method that performs the upload is `client.files.upload`.

```typescript
import Anthropic, { toFile } from "@anthropic-ai/sdk";
import fs from "fs";

const client = new Anthropic();
const file = await toFile(fs.createReadStream("report.pdf"), undefined, {
  type: "application/pdf",
});
const uploaded = await client.files.upload({ file });
console.log(uploaded.id, uploaded.size_bytes);
```